**Walk me through it: a user request matches my Agent Skill. What happens next, in order?**

Everything goes through bash. First, Claude reads `SKILL.md` from the filesystem, which brings the Skill's instructions into the context window. Second, where those instructions reference other files, say `FORMS.md` or a database schema, Claude issues additional bash commands to read them. Third, where the instructions mention an executable script, Claude runs it through bash and gets back only the output; the script's code never enters context.

For a PDF Skill asked to fill out a form, the first two steps could appear as these calls:

```bash
cat /mnt/skills/pdf/SKILL.md
cat /mnt/skills/pdf/forms.md
```

The second read happens because `SKILL.md` points to `forms.md` and the task involves a form.